A federation rule in the example response of the Claude API's List Federation Rules endpoint (`GET /v1/organizations/federation_rules`) includes workspace fields and audit fields. The workspace fields are `applies_to_all_workspaces`, `workspace_id` and `workspace_ids`. The audit fields are `created_at`, `created_by_actor_id`, `updated_at`, `updated_by_actor_id`, `archived_at` and `archived_by_actor_id`. An excerpt with placeholder values:

```json
{
  "applies_to_all_workspaces": true,
  "workspace_id": "workspace_id",
  "workspace_ids": ["string"],
  "created_at": "2024-10-30T23:58:27.427722Z",
  "created_by_actor_id": "created_by_actor_id",
  "updated_at": "2024-10-30T23:58:27.427722Z",
  "updated_by_actor_id": "updated_by_actor_id",
  "archived_at": "2019-12-27T18:11:19.117Z",
  "archived_by_actor_id": "archived_by_actor_id"
}
```